Yuki is building an automation tool for a museum's collections team, using TypeScript and Anthropic's Managed Agents. A colleague's review comment mentions an `execution_identity` on the agent, but the name is nowhere in the SDK copy that her project pinned some time ago. She has begun to wonder whether she needs to patch it in by hand.

She should look at the installed version first. In the google-cloud-sdk package of Anthropic's TypeScript SDK, version 0.1.0, released on 2026-10-14, added `execution_identity` to Managed Agents agents as part of its API support. If her pinned copy predates 0.1.0, upgrading is the way to get it.

One other change came with 0.1.0: native OpenTelemetry tracing in the client. If her app registers a global tracer provider, the SDK creates spans with it after the upgrade, unless she passes `openTelemetry: false` to the client or sets `ANTHROPIC_OPEN_TELEMETRY=false`.